Marcus, a researcher, sets a goal in Claude Code, starts some long-running work in the background and leaves for a meeting. When he returns, the session has checked on the work three times and then stopped checking. He wonders whether something broke.

Nothing did. Claude Code 2.1.246 changed `/goal` so that an idle session starts at most three check-ins on long-running background work per goal. After the third, it starts no more on its own.

The limit is lifted by the user. Marcus's next message in the session allows three more check-ins. If the background work is still running after those and he wants Claude Code to keep looking in on it, he sends another message.